A tax-minded advisor serves a family with several accounts, and lot detail came through for only some of them. He plans to sell a position at a loss in one account and worries that a purchase in another could create a wash sale, in which a repurchase close to a loss sale undercuts the tax loss.

The portfolio-rebalance-review skill in Anthropic's Claude for Financial Advisors plugin addresses both the check and its limits. It tells Claude to coordinate wash sales across every household account whose holdings and tax-lot detail it actually gathered. It also tells Claude to say so when the check couldn't cover them all.

The word "actually" sets the scope: accounts without gathered holdings and lot detail fall outside the check. The advisor should expect a statement that coverage was partial, consistent with the skill's rule against inventing holdings, lots or cost basis.